A fitness app keeps a price table to estimate its bulk workout-plan generation. Two rows, Claude Sonnet 4.5 and Claude Sonnet 4, were never filled in, and the developer wonders whether they deserve a place in the model picker.

For the Message Batches API, which runs Messages requests asynchronously at half the standard price, both models are listed at $1.50 per MTok (million tokens) of input and $7.50 per MTok of output.

Each row also needs a retirement note. Claude Sonnet 4.5 is retired except on Amazon Bedrock (bedrock-runtime). Claude Sonnet 4 is retired except on Claude Models on Google Cloud (Google managed). A retired model may still be available on other cloud platforms, while batch support covers all active models. Claude Sonnet 4.6 carries the same $1.50 and $7.50 batch rates without a retired label.